Custom desktop extension uploads give Team and Enterprise organizations a way to use organization-specific workflows that the public directory doesn't offer. A desktop extension is a local MCP (Model Context Protocol) server packaged as an .mcpb file for Claude Desktop. Once the extension is created, an Owner or Primary Owner opens Settings > Extensions in Claude Desktop, clicks "Advanced settings", goes to the Extension Developer section, clicks "Install Extension…" and selects the .mcpb file. Prompts then cover installation and configuration.